To let the details of RFC 7523 JWT Assertions be filled in later, the Model Context Protocol (MCP) design for the OAuth client credentials flow kept room for future profiles. For the contents of the JWT, it pointed to WIMSE Headless JWT Authentication; for the client's JWKS URI, which serves to validate the JWT, it pointed to Client ID Metadata. These pointers come from SEP-1046, dated 2025-07-23. The current MCP specification and its changelog, rather than this Final proposal, state the authoritative requirements.